**Briefing: Claude Quickstarts licensing, prerequisites and support**

*What it is.* Claude Quickstarts, published on GitHub as anthropics/claude-quickstarts, gathers starter projects for the Claude API. According to its README, each quickstart provides a foundation that a developer can build upon and customize for specific needs.

*License.* The project is licensed under the MIT License. The README states the license by name and directs readers to the file called LICENSE in the repository for the details, so a team that wants the terms should read that file.

*Prerequisite.* Using the quickstarts requires a Claude API key. A developer without one can sign up for free at console.anthropic.com.

*Support channels.* Under its Community and Support heading, the README lists two places to turn. The first is the Anthropic Discord community (anthropic.com/discord), which users can join for discussions and support. The second is the Anthropic support documentation (support.anthropic.com), which is there for additional help.

*Learning resources.* A separate list covers material for deepening one's understanding of Claude and the Claude API. It contains the Claude API Documentation at docs.claude.com, the Claude Cookbooks repository (anthropics/claude-cookbooks), described as a collection of code snippets and guides for common tasks, and the Claude API Fundamentals Course in the anthropics/courses repository.